# Troubleshooting: repositories are missing after installing the Claude GitHub App

**Applies to:** Code Review for Claude Code, which reviews GitHub pull requests on Team and Enterprise plans. It isn't available to organizations with zero data retention enabled.

**Symptom:** The Claude GitHub App, which gives Code Review access to your code, is installed, yet the repositories you expect don't appear in the admin panel.

Work through these checks in order.

1. **Check what the app can reach.** Open your GitHub organization's settings and find the Claude GitHub App under **Installed GitHub Apps**. See whether it has access to all repositories or only selected ones. Repository access is managed on GitHub's side, so this is where to correct it.

2. **Check how you authorized, if you use EMU.** Organizations on GitHub Enterprise Cloud with Enterprise Managed Users (EMU) should authorize Claude while signed in with the managed account and with an active SSO session. No separate enterprise-level approval step exists, so there is no such approval to wait for.

3. **Reconnect GitHub in Claude.** Go to your connectors at https://claude.ai/customize/connectors/yours, disconnect GitHub, and connect it again. The set of repositories the app may access remains a GitHub setting, as described in step 1.

4. **Escalate.** If the repositories are still missing, contact Anthropic's Support team (https://support.claude.com/en/articles/9015913-how-to-get-support). Include both your organization name and your GitHub organization name so the team can investigate.